Four follow-ups, none yet ticked off, end the sample client review prep document that Anthropic's Claude for Financial Advisors plugin uses to illustrate its `/pre-meeting` skill with the invented Miller household. They carry forward the document's planning topics and open items: modelling a partial Roth conversion and sending a summary, delivering the 529 comparison, and closing the umbrella policy review with a decision on the quote. Whether to rebalance is not settled in advance; that entry reads "Rebalance decision — confirm in meeting". The checklist is titled "8. Action Items Draft".